The Appointment Booking for GoHighLevel plugin, listed in the Claude marketplace, falls under a MakeBox plan. Its listing describes the coverage in one sentence: "One MakeBox plan covers all the tools and all MakeBox plugins for GoHighLevel." By that statement, the same plan extends to this appointment plugin, to the other MakeBox plugins for GoHighLevel, and to the whole set of MakeBox tools.